**Glossary: four terms used by the Claude API citations feature**

The citations feature of the Claude API lets Claude, on any active model such as `claude-opus-5-6`, attach supporting passages from supplied documents to its answers. Four terms come up constantly when working with it.

**Document format.** Citations accept three kinds of document: PDFs, plain text and custom content. A custom content document is a list of content blocks that the developer supplies. Whatever the format, only text is citable. Claude cannot cite an image, and that limit also covers pictures embedded in a PDF.

**Chunk.** A chunk is the smallest piece of a document that a citation can point to. The API divides document contents into chunks, and their size sets the minimum granularity of every possible citation. When the chunks are sentences, Claude can cite one sentence alone, or it can chain several consecutive sentences to cover a paragraph or a longer passage.

**Document index.** This number tells the application which document a citation refers to. Counting starts at 0 and follows the list of all documents in the original request, across all messages. In a request that carries a style guide, a changelog and a product manual in that order, index 0 is the style guide and index 2 is the manual.

**`cited_text`.** This field holds the passage that was cited. It does not count toward output tokens. An application that previously prompted Claude to write out direct quotes might therefore see cost savings after switching to the citations feature, although enabling citations slightly increases input tokens.